**Q: If I set `betas` on the `anthropic_beta_plugin_marketplace` data source, it adds to the list on the provider rather than replacing it. Correct?**

Correct. In the Anthropic Terraform provider, the `betas` argument of the `anthropic_beta_plugin_marketplace` data source is a list of strings, and its values are sent in the `anthropic-beta` header in addition to the provider's own `betas`. Whatever the provider already sends stays in the header, so the data source only needs to list the extra values.

`betas` is one of two optional arguments on this data source. The other is `organization_id`, a string that names the organization to read. The one required argument is `marketplace_id`, the ID of the plugin marketplace, prefixed `marketplace_`.